**I already get fast output from Claude Fable 5.2 in the Messages API. I'm moving to Managed Agents on the Claude API, so I assume it carries over?**

That assumption doesn't hold. On the Claude API, fast mode (faster inference on the same model, at premium pricing) is listed for Claude Fable 5.2 and Claude Mythos 5.2 only in the Messages API, not in Managed Agents.

Managed Agents on the Claude API offers fast mode on two models. It is available for Claude Opus 5.5 and in research preview for Claude Opus 5, where you contact your account manager for access. If the agent needs fast output, Claude Opus 5.5 is the choice with available status. Turn it on by setting `speed: "fast"` on the agent's model object.